A fiction-writing app calls Claude live on `/v1/messages` and saves failed work for a nightly Message Batch. One live request ended in a refusal that came with a token, and the developer is about to queue it with the rest.

This token needs a different route. With Resumable Messages (beta, header `resumption-2026-10-08`), a refusal on `/v1/messages` can return an `available_on_other_model` token, which is meant for retrying the turn on another model. Message Batches don't accept that kind of token, so it must be sent to `/v1/messages`.

The app's queue should therefore recognize `available_on_other_model` tokens and keep those retries on the live path. Refusals that happen inside a batch are a separate matter, because they carry no resumption token at all.